**Code with Claude Tokyo: sessions by Japanese companies**

The agenda for Code with Claude Tokyo, Anthropic's event, listed sessions in Japanese from several Japanese companies. On the main stage, Rakuten Group was scheduled for "Rakuten's AI-nization: Autonomy × empowerment", Mizuho Financial Group for a talk on building an AI-native engineering organization, and Nomura Research Institute for one on picking models with business-task benchmarks in a continuous eval (evaluation) loop. The breakout stage had CyberAgent / MG-DX on moving from "AI-assisted" to "AI-delegated" development, freee on "Rebuilding SaaS for AI", and Mercari on its move toward human-on-the-loop, AI-native software development.